**Q: Five MCP servers behind one Claude tunnel. I put OAuth on the two important ones and skipped the rest. Good enough?**

The recommendation for MCP tunnels on Claude Platform (research preview) is to require OAuth on every upstream MCP server, so the remaining three need it too. An upstream server is any MCP server reached through the tunnel.

Configure each one as the MCP authorization spec describes: https://modelcontextprotocol.io/specification/2025-11-25/basic/authorization

There are two gains. First, OAuth sits on top of the tunnel's own transport authentication as defense in depth, giving each server a second layer. Second, it allows user-level authorization at the data layer, so a server can authorize access for individual users. The servers you skipped currently get neither benefit.